A build engineer on a public-sector project would rather switch the meeting page to Zoom's government service through the dependency list than by editing endpoint settings in the front-end code. The Zoom Meeting SDK for Web offers that route for Zoom for Government (ZFG). The Zoom plugin's web reference, part of Anthropic's knowledge-work-plugins repository, lists it as Option 1, a ZFG-specific npm package. The package name stays `@zoom/meetingsdk`, and the version is a ZFG one:

```json
{
  "dependencies": {
    "@zoom/meetingsdk": "3.11.2-zfg"
  }
}
```

The version shown is `3.11.2-zfg`, marked by its `-zfg` suffix. Option 2 in the same reference is configuring ZFG endpoints instead. Government applications apply for their SDK credentials at the ZFG Marketplace, marketplace.zoomgov.com.